Every night, a surf-forecast startup's monitoring job reports that its Claude agent has drifted from the configuration file kept by the team. Nobody has touched the agent in weeks. The job fetches the stored agent, compares the whole object with the file, finds a difference and pushes an update.

The alarm is false. In Claude Managed Agents, a read of an agent can hold fields and default values that you never sent, so a whole-object comparison can report differences that mean nothing. To decide whether the agent needs an update, walk through the fields that your file sets and compare only those with the stored values, ignoring the rest.

When a real difference does call for an update, remember that updates replace `tools`: a custom tool resent without its `permission_policy` silently returns to the default, `always_allow`.